**I've handled plenty of deletion and access requests. Which recurring exemption questions does the privacy-legal dsar-response skill work through?**

The skill, in Anthropic's claude-for-legal repository, lists four. Does the record contain data about other people that must be redacted before production? Does a specific legal retention obligation block deletion, and what is the cite? Is there an active litigation hold covering this individual's data? Do backup rotation or technical-feasibility accommodations need to be documented? On the last point, the skill warns against using them as a general excuse. It also requires documenting every exemption claimed: if a regulator asks why something wasn't deleted, the answer "we had a legal obligation" needs a citation behind it.